# What Claude's web fetch tool does when you set nothing

A minimal web fetch definition in the Messages API has just a `type` and a `name`. Knowing the starting behavior shows which options a project needs to add.

| Parameter | Default or role | Version condition |
|---|---|---|
| `use_cache` | `true` | `web_fetch_20260309` or later |
| `response_inclusion` | `"full"` | `web_fetch_20260318` or later |
| `citations` | disabled | optional |
| `max_content_tokens` | optional cap on fetched text | optional |
| `allowed_domains`, `blocked_domains` | optional filters | cannot be combined |

Only `web_fetch_20260318` or later takes both of the first two rows. Microsoft Foundry deployments hosted on Azure support just `web_fetch_20250910` and get neither.

**Cached copies are allowed.** Leave this alone unless a user explicitly wants fresh content or the source changes rapidly. Setting `false` adds latency.

**Fetch results stay in the response.** This holds even when a completed code execution call (code that Claude ran in the same response) has already consumed them. Agentic workflows that have no use for the raw page can choose `"excluded"`, which removes those nested `server_tool_use` and result pairs.

**Nothing is cited.** Web search always cites, but web fetch needs `"citations": {"enabled": true}` before Claude can point to passages.

**A text cap is yours to add.** With `max_content_tokens`, longer fetched text gets truncated. The figure is approximate, and it does not apply to binary content such as PDFs.

**Domain lists are a choice of one.** A definition uses either the allow list or the block list. On Claude Managed Agents, put these fields, and `max_content_tokens` if needed, on the `web_fetch` entry of the agent toolset; web fetch there has no `citations` option.